The `anthropic_beta_environments` data source in the Anthropic Terraform provider accepts three arguments, and all three are optional. `betas` is a List of String, `include_archived` is a Boolean, and `max_items` is a Number. Its schema lists no required arguments. Two of the optional arguments can be set like this:

```hcl
include_archived = true
max_items        = 10
```